Aiko's invoicing backend refuses some of the calls Claude makes, because the arguments don't always have the shape she defined. She has written a cleanup layer that patches the input before passing it on, and the layer keeps growing.

Strict tool use in the Messages API addresses this. A JSON schema is the definition of the input a tool accepts. With strict tool use turned on, Claude's tool input matches that schema. It is something the developer switches on, so Aiko needs to enable it for her tools. The Claude Academy course "Tool use with the Messages API" teaches how, for developers whose basic tool loop already works; its code uses the Python SDK, with some JSON.